**Short on time here. Is there an Anthropic tool that gives me a starting point for a support ticket classifier prompt, or do I write it all by hand?**

You don't have to start by hand. The Claude Cookbook includes a metaprompt recipe that has Claude write a first draft of the prompt for you. It's a notebook that opens in Google Colab:

https://colab.research.google.com/github/anthropics/claude-cookbooks/blob/main/misc/metaprompt.ipynb

What you get is a first draft, so review it against what a ticket classification prompt needs. Check that it includes the text of the support request, asks for a one-sentence summary and an intent (the category label), and lists the intents that are valid for your support team.